A bakery chain's operations manager, Noor, notices that a seasonal hire who never signed up for Claude is getting answers from it in the scheduling channel on Slack. She wonders whether something is misconfigured.

Nothing is broken. By default, anyone in a channel where Claude Tag (Claude in Slack) has been added can address it. An access toggle controls who can use Claude, and it starts off on both the Team and Enterprise plans. While it is off, anyone in the connected Slack workspace can use Claude, even without a Claude account.

There is a cost consequence: with the toggle off, a DM from a member who hasn't connected a Claude account can bill to the organization. An Owner can turn on **Restrict to your organization** (Team) or **Restrict to roles with Claude Tag access** (Enterprise) to narrow access.